**I noticed `kms:Decrypt` in several of the Anthropic role policies for EFS. Doesn't that let those roles call KMS directly with my customer's key?**

Those grants work only through S3. In the Enterprise Frontier Safeguards (EFS) Amazon S3 Terraform file for a customer-held bucket, the verify, transcripts and review roles each carry this statement:

```hcl
{
  Sid       = "EncryptAndDecryptThroughS3"
  Effect    = "Allow"
  Action    = ["kms:GenerateDataKey", "kms:Decrypt"]
  Resource  = aws_kms_key.retention.arn
  Condition = { StringEquals = { "kms:ViaService" = local.s3_via_service } }
}
```

The resource is the single KMS key that encrypts the bucket. The `kms:ViaService` condition limits `kms:GenerateDataKey` and `kms:Decrypt` to requests that come by way of S3, so the statement doesn't cover a direct call to KMS.